An IT administrator named Grace has Claude Code run slow inventory scripts in PowerShell, and they keep reaching a two-minute limit. She searches for a PowerShell-named variable to lengthen it and finds only variables that start with `BASH_`.

Those are the right ones. Claude Code's PowerShell tool follows the same foreground timeout rules as the Bash tool and reads the same two environment variables, both in milliseconds. `BASH_DEFAULT_TIMEOUT_MS` is the timeout when Claude passes none, two minutes by default. `BASH_MAX_TIMEOUT_MS` is the ceiling on the timeout Claude requests, ten minutes by default, unless the first variable is larger. For a five-minute default, Grace sets:

```
BASH_DEFAULT_TIMEOUT_MS=300000
```

Background commands in unattended sessions are governed by a separate time limit.